Descending order in a FHIR search is requested with a `-` in front of the field name, as when `date` becomes `-date`. The parameter that takes such field names and orders the results by them is `_sort`. It appears among the additional search modifiers in the pagination reference that accompanies the `fhir-developer` skill of Anthropic's Claude for Healthcare plugin, with this example covering both `date` and `name`:

```
_sort=-date,name
```